**Any returned message means the summary worked, right?**

*My handler for background compaction on the Claude API swaps in whatever comes back, as long as the call completes.*

That's unsafe. Branch on `stop_reason` first. With background compaction (beta `compact-2026-09-04`), there are two outcomes:

- `"compaction"`: a summary exists. Remove precisely the messages you sent from the front of the history, insert the returned message in their position, and leave every turn added since then after it.
- Any other value: Claude produced no summary. Treat the request as failed and keep the full history untouched.

Swapping without this check would discard real messages with no summary to stand in for them.